A game studio's coding agent is asked to check thirty level scripts for a retired function call. The harness lets it start subagents, which are helper agents that each take part of the work, yet the agent reads the scripts itself.

Claude Opus 4.8 tends to spawn fewer subagents by default. Prompting can change that, so the developer should tell the model explicitly when delegation is desirable and when it is not. Anthropic's toy example for coding covers both sides:

```text
Do not spawn a subagent for work you can complete directly in a single response (e.g. refactoring a function you can already see).

Spawn multiple subagents in the same turn when fanning out across items or reading multiple files.
```

The second instruction matches the thirty-script check. The first tells Claude Opus 4.8 to handle a small edit to visible code on its own.